An unrecorded pause gives sessions no extra time on a Kubernetes install of self-hosted Claude Managed Agents. If the dispatcher never recorded that the agent was paused, idle time can run straight through the pause, and a session over its idle limit can lose `/workspace` soon after the unpause. A recorded pause is different, because the counted days begin again at zero. Those days belong to the `dispatcher.retentionDays` setting, which must be above `0` for the dispatcher to record a pause at all.